**Disabling thinking on Claude Opus 5 works for some of our PHP requests and fails with a 400 for others. What's the pattern?**

Look at the effort level on the failing requests. Effort is the setting in the Anthropic PHP SDK's `outputConfig:` argument that controls thinking depth. Claude Opus 5 accepts the following only when effort is `high` or lower:

```php
thinking: ['type' => 'disabled'],
```

Pair it with `xhigh` or `max` and the Claude API returns a 400. Claude Opus 5 defaults to `high`, so requests that don't set effort fall within the accepted range. For the rejected ones, either reduce effort to `high` or below, or keep the higher effort and stop disabling thinking.